# How to declare an internal MCP server's tools on a Managed Agents agent (Python)

This procedure creates a Claude Managed Agents (beta) agent whose custom tools mirror those of an MCP server on your network. A self-hosted sandbox worker serves the tools afterward.

**1. Install an MCP SDK next to the Anthropic SDK.**

```bash
pip install "anthropic[mcp]" "mcp>=1.24"
```

The version floor matters because `mcp` 1.24 renamed `streamablehttp_client` to `streamable_http_client`, and the script imports the new name.

**2. List the tools and create the agent.** Each MCP tool becomes one `custom` entry, with `name`, `description`, and `inputSchema` carried straight over. If the server paginates its list, declare all pages.

```python
import asyncio
from typing import Any, cast
from anthropic import AsyncAnthropic
from mcp import ClientSession
from mcp.client.streamable_http import streamable_http_client

MCP_SERVER_URL = "http://mcp.internal.example.com:8000/mcp"


def to_custom_tool(tool):
    return {
        "type": "custom",
        "name": tool.name,
        "description": tool.description or tool.name,
        "input_schema": cast(Any, tool.inputSchema),
    }


async def main() -> None:
    async with (
        streamable_http_client(MCP_SERVER_URL) as (read, write, _),
        ClientSession(read, write) as mcp_session,
        AsyncAnthropic() as client,
    ):
        await mcp_session.initialize()
        listed = await mcp_session.list_tools()
        agent = await client.beta.agents.create(
            name="Internal tools agent",
            model="claude-opus-5-6",
            tools=[
                {
                    "type": "agent_toolset_20260401",
                    "configs": [
                        {"name": "web_search", "enabled": False},
                        {"name": "web_fetch", "enabled": False},
                    ],
                },
                *[to_custom_tool(tool) for tool in listed.tools],
            ],
        )
        print(agent.id)


asyncio.run(main())
```

**3. Add a permission policy.** The script sets none. A custom tool falls back to `always_allow`, whereas the MCP toolset's default is `always_ask`. Give every wrapped tool its own `permission_policy`.

**4. Run it in the right place.** The client authenticates with your Claude API key, `ANTHROPIC_API_KEY`. Run the script where you normally create agents, and keep it off the worker host.